**Worked example: connecting an AWS role to the Claude API through the Claude Console**

An ECS task runs as the IAM role `inference-worker` in AWS account `123456789012`. It will call the Claude API through Workload Identity Federation (WIF), exchanging a token from the AWS STS `GetWebIdentityToken` API. Outbound web identity federation is already enabled in the account.

The developer opens the Workload identity page of the Claude Console at `platform.claude.com/keys/workload-identity`, clicks **Connect workload**, and picks the **AWS** tile. A wizard then handles three resources: it registers the issuer, creates a service account and creates a federation rule. Sending the same values to the Admin API is an alternative to the wizard.

First comes the federation issuer, the record of who signs the tokens. The developer copies the account-specific URL from the **Get Token Issuer URL** field on **IAM > Account settings**. That URL exposes a public JWKS (signing key set) endpoint, so discovery mode is the right setting:

```json
{
  "name": "aws-sts",
  "issuer_url": "https://<uuid>.tokens.sts.global.api.aws",
  "jwks": { "type": "discovery" }
}
```

Next is the federation rule, which maps matching tokens to the service account:

```json
{
  "name": "prod-inference",
  "issuer_id": "fdis_...",
  "match": {
    "subject_prefix": "arn:aws:iam::123456789012:role/inference-worker",
    "audience": "https://api.anthropic.com"
  },
  "target": { "type": "service_account", "service_account_id": "svac_..." },
  "workspace_id": "wrkspc_...",
  "oauth_scope": "workspace:developer",
  "token_lifetime_seconds": 600
}
```

Two values in `match` come from the token. The role's ARN appears in the `sub` claim as `arn:aws:iam::<account>:role/<role-name>`, and the audience is the one that the task passes to `GetWebIdentityToken`, here `https://api.anthropic.com`.